**`github.com/transparency-dev/formats` and transparency log keys**

`github.com/transparency-dev/formats` is a Go module that supports ECDSA note keys, and it is one example of tlog-tiles tooling that works with the Access Transparency transparency log (beta, Compliance API). It accepts the `verifier_key` string, the C2SP note-verifier form of a key, for entries whose `algorithm` is `ecdsa_p256_sha256`. The same holds for any other tlog-tiles tooling with ECDSA note key support. This compatibility applies to the ECDSA keys returned by `GET /v1/compliance/transparency_log/keys`.